**How the Claude Code CLI authenticates to a JetBrains IDE**

Connecting to the JetBrains plugin's local MCP server, `ide`, requires a token, and that token is new and random every time the IDE starts. It is saved in a lock file named after the server's port, at `~/.claude/ide/<port>.lock`. Setting `CLAUDE_CONFIG_DIR` moves the file's location to `$CLAUDE_CONFIG_DIR/ide/`. The Claude Code CLI can connect only by sending this token in the `X-Claude-Code-Ide-Authorization` header.